**I assumed every skill from a single MCP server has a unique name. Isn't that enforced?**

It is recommended but not guaranteed. The Model Context Protocol (MCP) Skills Extension proposal (SEP-2640, Final status, created 2026-04-23) says that names within a server's `skills/list` result SHOULD be unique, and also that hosts MUST NOT assume they are. `skills/list` is the method that enumerates the Agent Skills a server serves.

Duplicates arise in two ways. Skills at different paths can end in the same segment, so `acme/billing/refunds` and `acme/support/refunds` are both named `refunds`. A skill nested inside another skill's directory can also carry the same name as a top-level skill. A host that stores listing entries in a map keyed by name would lose one skill in either case.